**Where do I hook up Google Cloud for Claude Tag? I can't find it.**

Open the Claude admin settings, look under **Claude Tag** in the sidebar, and choose **Federated agent access**. On that page, go to the **Cloud roles** section and click **Connect a Google Cloud identity**.

Only two kinds of people can do this: an organization Owner, or an admin with full Claude Tag management permission. If you hold neither role, ask someone who does to run the dialog. The connection lets Claude exchange a short-lived identity token at a workload identity pool you create in Google Cloud, so no service account key is stored in Claude. Set up the pool, provider, and IAM grants in Google Cloud first, and connect the identity afterward.